Overview, financials, operations, growth and then Q&A make up a typical agenda for a management presentation to prospective buyers. Three ground rules accompany it: the meeting is not recorded, confidentiality applies, and questions follow a stated format. Both lists appear in the management meeting invitation step of process-letter, the skill for sell-side M&A letters in the Investment Banking plugin of Anthropic's GitHub repository anthropics/financial-services.